A tutoring marketplace's Ruby script compares each service login with the URL paths that it should cover. It converts `nil` to an empty list, and so it flags three logins as open to every path.

The script reads Bundle credentials from the Claude Tag API (beta, Claude Enterprise organizations only). An empty `path_prefixes` list does match every path, but these three credentials have `read_only` set to `true`. For a read-only credential the API doesn't show paths at all: `path_prefixes` is always `null`, which appears as `nil` in Ruby and Go, `None` in Python and Rust, and `Optional.empty()` in Java. The field is `pathPrefixes` in Java and PHP and `PathPrefixes` in C# and Go.

The script should report those paths as unknown, and a person should check them in claude.ai.